**I'm new on a team with a lot of services, and I worry about building an endpoint someone already wrote. A colleague mentioned api-discovery in the Treblle plugin for Claude. Isn't that meant for reviewing an API after it's finished?**

No, its place is before the work starts. The api-discovery component, included in the Treblle plugin in the Claude plugin marketplace, checks Treblle for APIs and endpoints that already exist before new ones are built. It also discovers what APIs an organization already has, which suits someone still learning a team's services. Its description says to use it when the user is about to build, add, design or scaffold. For your case, that means the check for an existing endpoint comes while you are still planning the new one.